Identifying the reference drug depends on the regulatory pathway, according to the clinical-trial-protocol skill in Anthropic's healthcare plugin. When the product is a generic following the ANDA route, or a modified approved product following 505(b)(2), Claude looks the reference up in the Orange Book. When it is a biologic on the BLA route, the lookup goes to the Purple Book. The skill's notes for Claude describe both books as "essential".